Because an owner is legally responsible for what an ad publicly promises, a made-up price or guarantee creates liability. A headline such as "100% Satisfaction Guaranteed — Same-Day Service, Always" fails if the owner never said either thing. Copy should stay within the owner's real offer, and any bolder claim should be put to the owner as a question about its truth before it is written. Claude is given this rule by ad-manager, a skill in Anthropic's Small Business plugin.